Sending the opt-in once at the start of a conversation isn't enough to get status lines during Claude's reasoning. Each streamed Messages API request with `thinking.display` set to `"titles"` has to carry a beta header, and a request without it returns a 400 error. Model support is also limited to select models, among them `claude-opus-5-6`, `claude-sonnet-5-6` and `claude-haiku-5-5`. The feature is thinking titles, still in beta, and the header it requires is `thinking-display-titles-2026-12-01`.